A designer at a car-wash membership company is mocking up the admin screen that shows failed AI calls, and she asks Henrik Lund for a realistic sample of a rejected experimental setting.

The Claude API enables experimental features, called betas, through the `anthropic-beta` header. A request sent with `anthropic-beta: invalid-beta-name` gets HTTP status `400` and this body:

```json
{
  "type": "error",
  "error": {
    "type": "invalid_request_error",
    "message": "Unexpected value(s) `invalid-beta-name` for the `anthropic-beta` header. Please consult our documentation at platform.claude.com/docs or try again without the header."
  },
  "request_id": "req_011CcnGfC9fELffo2EALu4Wd"
}
```

The sample gives her three things to lay out: the error type `invalid_request_error`, the message that quotes the rejected name, and the request ID. A beta that the organization has no access to also produces a `400` error.